On Monday, a mobile developer spent ten minutes explaining his team's naming conventions to Claude Code. On Tuesday he started a new session, and Claude showed no trace of that conversation.

This is expected. Sessions in Claude Code are independent: every new one begins with a fresh context window, the working space that holds what Claude can currently see, and it carries no conversation history from earlier sessions. Two features carry knowledge across that gap. CLAUDE.md is a markdown file where he writes his own persistent instructions, so the naming conventions belong there. Auto memory is where Claude itself saves learnings as he works, such as his preferences, so they persist from one session to the next. If he wants Monday's actual conversation back, he resumes that session with `claude --continue` or `claude --resume`.